A maintainer, Ngozi, has a job that calls Claude but truly cannot run on the firewalled machine. The security check keeps failing on it, and someone suggests turning the check off for now.

The `CLAUDE.md` of the GitHub repository anthropics/claude-agent-sdk-typescript rules that out: "Do not skip or weaken the check." The check in question is `.github/workflows/workflow-hardening.yml`. For a job that cannot meet the egress-firewall runner protection (`runs-on: ubuntu-24.04-firewall`) or the auto permission mode protection (`--permission-mode auto`), the file gives another route. The job is added, with the reason, to the matching exemption table in `.github/scripts/check_workflow_hardening.py`. Ngozi therefore adds her job to the table that matches the runner protection, writes down why it cannot use `ubuntu-24.04-firewall`, and leaves the check itself unchanged.